**Q: So a verify query in /math-proof:siege gets the proof word for word, not the judge's summary of it?**

Yes. In the siege skill of the math-proof plugin, a verify query carries the complete argument verbatim. The judge assembles it from the worker's answer file with shell tools such as `cat` and `sed`, never retyping or paraphrasing. The query asks for a step-by-step check of every inference, ending in an explicit verdict on whether the chain proves the claim exactly as stated. Verify queries count as attempt queries, with first line `kind: attempt`. A positive certification enters the ledger as a PROVED line tagged [AUDIT], naming the query's locator and citing by number the [GOAL] entry it certifies.